**Fixing mismatched repository URLs in Claude Code telemetry**

Developers who clone the same repository over SSH and over HTTPS can end up with two different URLs in Claude Code's OpenTelemetry repository attributes. The fix is to supply the value yourself rather than rely on what Claude Code works out from the `origin` remote. Supplying the full URL key, `vcs.repository.url.full`, limits the reported `vcs.*` keys to the ones you declared, so list the owner, name, or provider keys alongside it if you need them. These declarations belong in `OTEL_RESOURCE_ATTRIBUTES`.